A covenant breach risk assessment through Claude's Databricks integration might run in four steps at an example private equity firm. First, Genie (natural language to SQL) identifies portfolio companies with debt, focusing on leverage >4x. Second, Claude calls the firm's Unity Catalog function `calculate_normalized_ebitda()` on each high-leverage company to establish a baseline. Third, it runs `estimate_debt_capacity()` with 15%, 20% and 25% decline scenarios per company. Fourth, Genie queries historical financials for deteriorating working capital trends. Both functions are custom ones that the example firm created in its own workspace.